A travel agency prototyped an agent that looks up hotel availability on partner websites, using Claude Mythos 5.2 on the Claude API. Production is to run on Claude Platform on AWS, and the developer assumes that some Mythos version will carry over.

For the browser use tool, none is listed. This tool, declared as `browser_toolset_20260801`, lets Claude operate webpages in a browser the agency runs. Its supported models on Claude Platform on AWS come only from the Fable, Opus, Sonnet and Haiku families: Claude Mythos 5.2, Claude Mythos 5.1 and Claude Mythos 5 are all absent.

Two routes remain. The developer can stay on Claude Platform on AWS with a listed model such as Claude Fable 5.2 or Claude Opus 5.6. Or the agent can keep Claude Mythos 5.2 on a platform that lists it, such as the Claude API or Amazon Bedrock (bedrock-runtime).